**Which way into Claude for commerce fits your starting point?**

Teams adopt Claude for commerce, the open-source blueprint for a customer-facing shopping agent and an operator-facing merchant agent, from different positions. The deciding questions are whether an agent already exists and whether you want the blueprint's Claude Code plugin to do the building.

| Your position | Route |
| --- | --- |
| No agent yet, working in Claude Code | `/scaffold-commerce-agent` |
| An agent already running | `/review-commerce-agent` |
| Prefer to write the adaptation yourself | Manual adaptation |

**Starting from zero.** `/scaffold-commerce-agent` begins with an interview about your stack. It plays the resulting plan back to you and then scaffolds on the reference packages. The output can be a shopping agent, a merchant agent, or both, so a marketplace that serves buyers and sellers can request the pair.

**Starting from a live agent.** `/review-commerce-agent` is intended for an agent you already run. After mapping that agent and comparing it with the reference, it converts the parts you select. This suits a team that wants some of the reference design without adopting all of it.

**Doing without the plugin.** The reference can be adapted by hand. You implement the backend interface (shopping or merchant) on top of your own services, use the configuration flags to turn off systems you don't have, and supply a brand name, an assistant name, and a voice.

The two commands above are half of the plugin's set. The remaining two, `/add-commerce-flow` and `/author-commerce-evals`, extend an existing agent by one flow and build an eval suite. All four together span the path from nothing to a tested agent. On any route you end up with your own fork, because the blueprint is neither a hosted service nor a supported product.